**Q: What information does Canopy keep for each project? I'm curious where an issue key like CAN-123 comes from.**

The Canopy build plan, in Anthropic's archived `riv2025-long-horizon-coding-agent-demo` repository, gives each project an `issueCounter`, a number used to generate issue keys like CAN-123. The project's own `key` is unique, uppercase and at most 10 characters, such as "CAN" or "PROJ". A project also has a uuid `id`, a required `name` of up to 100 characters, an optional markdown `description`, a `leadUserId` for the project lead, and an optional `defaultAssigneeId` for auto-assigning new issues. The remaining fields are `createdAt` and `updatedAt` dates, a hex `color`, an `icon` (emoji or icon name), an `isArchived` boolean, and a `settings` object for workflow customization and permissions.